**I use AI chat daily, but I'm still babysitting every step. Does AI Fluency for Scientists go beyond chatting?**

It does, in "Learn to work agentically," one section of the Claude Academy course AI Fluency for Scientists (beta). It names the limit you're hitting: in a chat you direct each step, so the AI saves you time only while you are present. The section teaches you to hand over an entire workflow and to work out whether the result deserves your trust. You finish with two things: a tested skill that does part of your work the way you would do it, and an agent that reports on your field every week.